The 400 error `cannot_sign_out_primary_owner` marks the one role that the beta Admin API member sign-out can't touch in a Claude Enterprise organization. No one in that organization can sign out its primary owner, and the Members page offers no way around this. The primary owner ends their own sessions from their account settings in claude.ai. Only the role held in this organization is considered, so a member who is primary owner of a different organization can be signed out through `POST /v1/organizations/users/{user_id}/sign_out`.